If a local clone is sitting on a feature branch when an engineer clicks a runbook link that opens Claude Code there, the session starts on that feature branch. No checkout happens as part of the launch, and the directory is used just as it was left. Leaving the checked-out branch alone is how Claude Code's `claude-cli://` deep links behave.